A support engineer named Ingrid gets a message from a teammate: "My Claude Code customization stopped working, and there's no error anywhere." Ingrid suspects a report exists and the teammate is looking in the wrong place.

Claude Code does leave a trace. It writes one line naming the mod in cases such as a code error that stops the mod from loading, a hook that was skipped, or a refusal by another mod. Where that line lands depends on the session type:

- A session that hot-reloads a plugin directory shows a dim line in the transcript.
- Any other interactive session writes it to the debug log, available with `claude --debug`.
- A `claude -p` run with `--plugin-dir` prints it to stderr in the default text output format, except that a refusal by another mod goes to the debug log.

Ingrid's first question is how the teammate started Claude Code.